**CMEK: batches, skills, backups. Whose key?**

Yours, in all three cases. On Claude Platform, customer-managed encryption keys (CMEK) encrypt the data that the Batch API stores at rest with the customer's key, and the same is true of data that the Skills API stores at rest. Backups and snapshots inherit the key, so those copies are encrypted with your key as well. The words "at rest" matter here, because data that isn't at rest falls outside your key and is encrypted with Anthropic's key instead.